**Questions and answers: testing a Ruby MCP server with Claude for Desktop**

**What role does Claude for Desktop play?**
It is a Model Context Protocol (MCP) host, the application that launches your server and connects to it. The Ruby weather server tutorial uses it for simplicity, and servers can connect to any client.

**What do I need before I test?**
You need the app itself, available from https://claude.ai/download. If it is already on your machine, update it to the latest version first.

**Where do I list my server?**
Servers go under the `mcpServers` key in the app's configuration file, `claude_desktop_config.json`.

**What does an entry for a Ruby server look like?**
On macOS or Linux, the weather server is registered this way:

```json
{
  "mcpServers": {
    "weather": {
      "command": "bundle",
      "args": ["exec", "ruby", "weather.rb"],
      "cwd": "/ABSOLUTE/PATH/TO/PARENT/FOLDER/weather"
    }
  }
}
```

**How does the app interpret that entry?**
The key `"weather"` is the server's name. `command` and `args` together form `bundle exec ruby weather.rb`, which Claude for Desktop runs in the directory given by `cwd`. Replace the placeholder with the absolute path of your project.

**Why do I see no MCP controls in the app?**
The MCP UI elements stay hidden until at least one server is properly configured.

**Is the edit enough by itself?**
One more step follows: save the file, then restart Claude for Desktop.